A message sent first in a list at Claude Managed Agents session creation is also stored first. If a developer lists a `user.message` with background followed by a `user.message` with the task, both are validated and persisted in that order, each with a server-assigned ID, before the create call answers. Content that would break the send-events endpoint's per-event rules breaks them here too, because the platform handles the events exactly as if they had been posted there right after creation. The field that behaves this way is `initial_events`.